Unicode homographs, characters that look the same as other characters, can bypass the domain filters on Claude's web tools. Spelled with a Cyrillic `а`, `аmazon.com` appears identical to `amazon.com` yet is a different domain. For that reason, `allowed_domains` and `blocked_domains` lists should contain ASCII-only names, and entries already in them should be audited for non-ASCII characters.